**Worked example: parsing a rental inquiry with the Ruby SDK**

A bike rental shop receives free-text inquiries and wants each one as a record. Structured outputs, a stable Claude API feature, make Claude's response follow a JSON schema that travels with the request. Here the schema is a Ruby hash passed raw in `output_config`, with `claude-opus-5-6` as the model:

```ruby
client = Anthropic::Client.new

response = client.messages.create(
  model: Anthropic::Model::CLAUDE_OPUS_5_6,
  max_tokens: 1024,
  messages: [
    {
      role: "user",
      content: "Extract the booking details: Mara wants an e-bike on Saturday and asks for a helmet."
    }
  ],
  output_config: {
    format: {
      type: "json_schema",
      schema: {
        type: "object",
        properties: {
          customer: { type: "string" },
          bike_type: { type: "string" },
          helmet: { type: "boolean" }
        },
        required: ["customer", "bike_type", "helmet"],
        additionalProperties: false
      }
    }
  }
)

text = response.content.find { it.type == :text }.text
booking = JSON.parse(text)
p booking
```

The JSON arrives in a text block, so the code finds that block and decodes it with `JSON.parse`. The single object sets `additionalProperties` to `false`, which every object in a raw schema needs.

Two follow-up questions arise once the shop extends this. The first is whether `customer`, `bike_type` and `helmet` come back in a particular sequence. Property order is one of the subjects of the structured outputs schema rules, so the answer should be taken from those rules and not inferred from one response.

The second is whether the SDK can adapt a schema that was written elsewhere. The Claude SDKs' structured outputs helpers transform schemas for this feature, and Ruby is one of three SDKs, with Java and PHP, that have options there. When preparing a raw schema by hand, remove unsupported features, which return a 400 error, and keywords outside JSON Schema, such as OpenAPI's `nullable`.